`scope_id`, the Files API list filter that selects the files of one Claude Managed Agents (beta) session, has minimum SDK versions. The TypeScript package `@anthropic-ai/sdk` must be at 0.88.0 or later, and the Python package `anthropic` must be at 0.92.0 or later. Releases older than these do not type the `scope_id` parameter.